Claude Platform on AWS, the Anthropic-operated access to Claude through AWS, takes the same model IDs as the first-party Claude API. These are bare strings such as `claude-opus-5-6` and `claude-sonnet-5-6`, and no provider prefix goes in front of them. The `anthropic.` prefix is a convention of Amazon Bedrock model IDs and should not be added here. In a Python call, the argument looks like this:

```python
model="claude-opus-5-6"
```